`ToolError` and `betaZodTool` are used together in the Anthropic TypeScript SDK but come from separate beta modules. `betaZodTool`, which defines a tool from a Zod schema, is in `@anthropic-ai/sdk/helpers/beta/zod`. `ToolError`, which reports a tool's failure to the model, is in `@anthropic-ai/sdk/resources/beta/messages`. One use is rejecting invalid input within the tool's `run` function. Its argument has to be a string or text blocks. In the snippet, `isValidUrl` is the application's own check.

```typescript
import { betaZodTool } from "@anthropic-ai/sdk/helpers/beta/zod";
import { ToolError } from "@anthropic-ai/sdk/resources/beta/messages";

// inside run
if (!isValidUrl(input.url)) {
  throw new ToolError(`Invalid URL: ${input.url}`);
}
```